"Can I cook the recipe at this link with what's in my pantry?" a user asks a meal-planning app built on the Claude API. The response contains a call to the app's own pantry lookup and a page fetch with no result, and the developer reads that as a failed fetch.

The fetch hasn't run yet. `web_fetch` is a server tool, run by Anthropic, while the pantry lookup is a client tool, run by the app. When Claude calls both kinds in the same group of parallel tool calls, the server-side loop hands control back before the server tool runs. The response has `stop_reason: "tool_use"` and a `server_tool_use` block with no result block.

The app runs the pantry lookup and returns its output in a `tool_result` block on the next request. It sends no result for `web_fetch`; the API runs that tool after the client results arrive.